**Why do I have to opt in with an extra header just to pay less when I retry a refused Claude request?**

The feature that you want, fallback credit, is still in beta. Claude Platform uses beta headers to give access to experimental features and new model capabilities before they become part of the standard API, so using a beta such as this one means sending its header.

When you write the retry yourself on the Messages API, send `fallback-credit-2026-07-01` on the first request and again on the retry, along with the refusal's `fallback_credit_token` on the retry. If you don't need custom retry logic, server-side fallback and client-side fallback both apply the credit for you.